**Q: I don't have time to learn signatures and attestations. What's the minimum rule for deciding which MCP servers to install on my computer?**

Use three conditions. Install a local Model Context Protocol server only if you can read its source code, only if you can identify who publishes it, and then pin the exact version so that it doesn't track `latest`. That is the default to fall back on whenever you're unsure about provenance, meaning where a package came from and who built it. A server with hidden source or an unknown publisher fails the rule, no matter how popular its registry listing is. Remember to revisit the pin when a security advisory appears, since a pinned version stays vulnerable until you update it yourself.